`canUseTool` (`can_use_tool` in Python) can drive clarifying questions in a terminal app built on the Claude Agent SDK. It routes calls named `"AskUserQuestion"` to a handler that prints each question's `header` and `question`, lists numbered options with `label` and `description`, and reads input. Numbers, comma-separated for `multiSelect`, become labels joined with `", "`; anything else is used as free text. The handler returns the original `questions` and the `answers` mapping. The Python parser:

```python
def parse_response(response: str, options: list) -> str:
    try:
        indices = [int(s.strip()) - 1 for s in response.split(",")]
        labels = [options[i]["label"] for i in indices if 0 <= i < len(options)]
        return ", ".join(labels) if labels else response
    except ValueError:
        return response
```